An empty refusal field is no proof of a working key for Claude on Google Cloud's Agent Platform. On an `active` CMEK (customer-managed encryption key) region status in the Claude API's beta Google-managed data controls, the reason Google Cloud KMS refused the latest use of the key is in `error`, and `null` shows only that the region has no refusal to report. The time of the most recent successful KMS answer is `last_checked_at`, which can also be `null`. The moment the region last turned `active` is `validated_at`. Each time is an RFC 3339 string.